**Here's a niche one. One of our agents passes work to another, and we deliver the handoff note as a system message right after the tool results. Can that message stay as written on Claude Opus 5.6?**

Give it an introductory line first. When you migrate Messages API code to Claude Opus 5.6, any system message that comes after tool results and carries either a handoff note or a decision should get a line that introduces it. Your starting model makes no difference: the step is the same from Claude Opus 5.5, from earlier Opus models back to Claude Opus 4.1, and from Claude Sonnet 5, Sonnet 5.5 or Sonnet 5.6. If you never send such messages after tool results, there is nothing to change.